**If my traffic to a Claude model keeps growing steadily, will the Claude API's ramp limit eventually let me go past my normal rate limit?**

No, your rate limit is the ceiling. The ramp limit, which caps how fast your organization's token usage on a model can grow, is built from two parts: your organization's highest per-minute usage of that model in the recent past, and an increment called the step. Add them together and you have the ramp limit.

In any given minute you can use up to one step more than that recent peak. When those requests succeed, the peak moves up and the ramp limit moves up with it. The climb ends once the ramp limit reaches your organization's rate limit, where it stops rising.